`role-duration-seconds` is the input on the `aws-actions/configure-aws-credentials@v4` step that sets how long the job's temporary AWS credentials last. For the Claude Security GitHub Action on Amazon Bedrock, the sample sets it to `14400`, and the IAM role's maximum session duration is set to 4 hours. The scheduled scan workflow uses `21600`, with a maximum session duration of 6 hours.

```yaml
          # In the scheduled workflow: 21600.
          role-duration-seconds: 14400
```